Messages exchanged before the server was launched are still within reach of the history and search features of Anthropic's iMessage plugin for Claude Code. The reason is that the plugin queries `~/Library/Messages/chat.db` directly with SQLite, and those queries cover the full history. The same file is how the plugin notices new messages. Outgoing texts take a different route, going through AppleScript to Messages.app.